**Output schema, system prompt, injected user text: which ones can the customer read?**

We use all three on Claude Platform, and one customer is taking over their EFS bucket.

Only the injected user text is shown in Transcripts, the readable copies of prompts and responses that Enterprise Frontier Safeguards (EFS) sends to the bucket for requests leading to a Safety Case. On Claude Platform, Transcripts leave out your system prompt and your output schemas. Whatever you add to user messages appears along with those messages.

Being left out of Transcripts doesn't make the system prompt a safe place for secrets. If this customer holds the bucket and sends requests, they might infer the system prompt, whether or not a Safety Case is ever created.